**Disabling a telemetry destination from automation**

An automated job that disables or edits a Claude Platform telemetry destination can't rely on an Admin API key. Since December 9, 2026, every API key from the Claude Console has been able only to view and test destinations. A person can make the change in the Console or by signing in to the `ant` CLI as an admin. A job can authenticate with an `org:admin` token from a service account. With either the token or the CLI sign-in, the environment must not define `ANTHROPIC_API_KEY`.